**My teammate says the New Relic connector can tell us how a deploy affected things and even write up reports. Is that right?**

Your teammate is right on both counts. With the New Relic connector, Claude can analyze deployment impact, and it can also analyze errors, logs, transactions and golden metrics. For write-ups, the connector generates two kinds of report: alert insight reports and user impact reports. After a release, you might ask Claude to analyze the deployment's impact and the errors, then request a user impact report. One condition applies: the connector's AI analysis tools require New Relic's Advanced Compute add-on.